**Q: I assumed the Cookbook's router picks a category and answers the ticket in a single request. Is that how it works?**

No, it takes two LLM calls. In the December 2024 Claude Cookbook notebook "Basic workflows," the Python function `route(input: str, routes: dict[str, str]) -> str` receives a dictionary whose keys are route names and whose values are specialized prompts.

Call one only classifies: a selector prompt lists the options from `list(routes.keys())`, and the model's pick is parsed into `route_key`. Call two does the real work with the chosen prompt:

```python
selected_prompt = routes[route_key]
return llm_call(f"{selected_prompt}\nInput: {input}")
```

Here `llm_call` is the notebook's helper for sending a prompt to the LLM. The function returns the second response. It is a sample for understanding routing and is not production code.